A travel-planning chat service keeps a dashboard of which model answered each turn. It counts backup answers by looking for a `fallback` block in the response, and the numbers look wrong: some turns clearly came from the backup model, but no such block is present.

The service uses server-side fallback, the Claude API beta (header `server-side-fallback-2026-07-01`) that retries refused requests on another model. Those turns are the work of sticky routing, which sent them straight to the fallback model. No model declined on such a turn, so there is no refusal for a `fallback` block to record.

The dashboard should identify these turns by their `fallback_message` entry. Checking for that entry catches the fallback answers that the block-based count misses.